`stop_reason: "max_tokens"` on a Claude Sonnet 5.5 structured outputs response should count as a failure and trigger a retry, even when the text contains valid JSON. At `low` and `medium` effort, the model occasionally thinks until it hits the `max_tokens` limit; at `high` and above this almost never happens. Size `max_tokens` to cover both thinking and the JSON, without exceeding what one attempt is worth spending.